**Server4Agent is just a single connector, right? Nothing else in the package?**

No, the Server4Agent plugin for Claude includes two components, and their names differ only in the capital letter. The first, Server4agent with a capital S, is the connector, and it connects to the address mcp.server4agent.com. The second, server4agent in lowercase, is the component for building and hosting projects. The Claude marketplace listing describes that second component as building and hosting web pages, sites, apps, APIs, bots and scheduled jobs at a live URL on a persistent server. Both appear under the heading "What’s included" on the plugin's listing.